When a `client_id` arrives in URL format, the recommended response is to retrieve the metadata document at that URL and to cache it for future requests according to the HTTP cache headers. Security handling should follow Section 6 of the Client ID Metadata Document draft together with MCP's Client ID Metadata Document Security guidance. The Model Context Protocol (MCP) specification (2026-07-28) states these behaviors as SHOULD requirements for authorization servers that support Client ID Metadata Documents.